**Design note: the state a manual Go tool loop carries between requests**

A manual tool loop on the Claude Messages API makes a series of requests, and your program holds everything that links them. With the Anthropic Go SDK there are four pieces of state to plan for.

**The history.** It begins as one user message and is passed as `Messages` on each call:

```go
client := anthropic.NewClient()
messages := []anthropic.MessageParam{
    anthropic.NewUserMessage(anthropic.NewTextBlock("What is 2 + 3?")),
}
```

It grows in two ways. Each assistant response is added first with `messages = append(messages, resp.ToParam())`. Tool results follow as one user turn per response, built from a `[]anthropic.ContentBlockParamUnion` with `anthropic.NewUserMessage(toolResults...)`.

**The tool list.** It is built once, outside the `for` loop, yet it goes out with every request alongside the history:

```go
resp, err := client.Messages.New(context.Background(), anthropic.MessageNewParams{
    Model:     "claude-opus-5-6",
    MaxTokens: 16000,
    Messages:  messages,
    Tools:     tools,
})
```

**The container ID.** No container ID exists until a response includes a container. From that response onward, the ID has to accompany all subsequent requests. That includes a request that resumes a `pause_turn`, the stop reason (`anthropic.StopReasonPauseTurn`) reported when a server-side tool hits its iteration limit. Such a resume adds no user message, so the history ends with the paused assistant response.

**The pause counter.** This value stays local and is never sent. An integer declared before the loop counts consecutive pauses. One workable policy gives up when the turn remains paused after 5 resumes and returns the counter to 0 whenever a different stop reason arrives.